**Capacity memo: long-running sessions on Kubernetes**

*Scope: self-hosted Claude Managed Agents servers deployed with the server Helm chart.*

**Memory.** The chart's `server.resources.limits.memory` value defaults to 6 GiB. The server derives its default event read limit, the most bytes of one thread's events that it reads into memory, from that memory limit: 6 GiB gives 1 GiB, and 10 GiB gives 2 GiB. For comparison, a Docker Compose `cma-server` container has no memory limit by default and gets 512 MiB. To support longer sessions, raise the chart value, raise `server.goMemLimit` as well if the deployment sets it, and apply the change. Increasing `limits.max_event_read_bytes` without more memory risks running a server out of memory.

**Request size.** A second ceiling applies to each model call. `limits.max_model_request_bytes` (`CMA_LIMITS__MAX_MODEL_REQUEST_BYTES`) allows `67108864` bytes (64 MiB) of messages by default. The server tries to make oversized messages fit by dropping images and PDFs and then by summarizing. If they remain too large, the session ends permanently. A higher value is appropriate only for a model gateway that accepts larger calls, and a changed value should be no smaller than 1 MiB.

**Context tokens.** Compaction is measured in tokens rather than bytes. A turn compacts its history at roughly 90% of the model's context window unless `compaction.triggers` names another size for that model ID:

```yaml
compaction:
  triggers:
    acme-sonnet: 80000
```

The lowest accepted trigger is `50000`, and a model can be listed only if it supports compaction. On Kubernetes, this YAML belongs in the chart's `server.config` value.